`anthropic.String(string)` and `anthropic.Int(int64)` are constructors in the Anthropic Go SDK that set fields of type `param.Opt[T]`, which is the type of most optional primitive request fields. Such fields are tagged `omitzero`, so an untouched one never appears in the request to the Claude API. Once a constructor sets the field, the value is sent, and that includes zero: `anthropic.Int(0)` puts an explicit `0` in the request.

```go
point := anthropic.Point{ // illustrative type
	X: 5,
	Y: anthropic.Int(0), // optional field, explicitly sent as 0
}
```